"Agents that remember", a Code with Claude workshop, starts from a problem that its description states this way: "Every time you close a session, your agent loses everything it learned." The description names two outcomes for participants by the end of the 45 minutes. They will have an agent that remembers across sessions, and they will know how to set this up for their own agents.